A clinical research coordinator spends her mornings typing in results and sorting files. Her afternoons go to jumping between a study document, a spreadsheet, a slide deck and email, explaining the same project from scratch in each.

Anthropic presents two products to life science teams for these two problems. Claude Cowork automates routine lab workflows and data processing tasks, handling repetitive work such as data entry and file management so that scientists can focus on discovery. Claude for Microsoft 365 covers the afternoon: refining a clinical study in Word, updating trial data in Excel, building research presentations in PowerPoint and coordinating the team in Outlook. Anthropic says Claude carries context across all of it, from one of these applications to the next.